Sometimes the correct step in a Claude API version upgrade is to leave a set of calls alone. Don't bump the Anthropic SDK for them, and if the code chooses the API version directly, don't change the version it sends. This applies to Amazon Bedrock calls that target a Claude model numbered 4.6 or lower, because Bedrock limits API version `2026-10-21` to Claude 4.7 and later models. The hold lasts until those calls are moved to one of the newer models.